`agent.version`, returned with the object from `client.beta.agents.create()`, lets a TypeScript program tie a Claude Managed Agents session to the exact agent version it has just created. It goes next to `agent.id` in the pinned form of `agent`:

```ts
await client.beta.sessions.create({
  agent: { type: "agent", id: agent.id, version: agent.version },
  environment_id: environmentId,
  async_tools: { type: "enabled" },
  title: "Hello World Session",
});
```

Passing `agent.id` alone as a string would select the latest version instead. `async_tools` is create-only and changes how the client answers calls.